**We've used code-graph tools before and usually assume queries leave no trace. With the Graphify plugin in Claude, are there any side effects from just picking a workspace and running queries?**

There are two worth knowing about. Choosing a workspace can change the default workspace on your Graphify account, so a selection made during one Claude session may change that setting. The second involves trail capture: when it is enabled, some queries can also save the query's intent as repository memory, the store of decisions, constraints and notes that Graphify keeps for a repository. That second effect applies only with trail capture turned on, and only to some queries. Neither effect touches your code, since the Graphify listing says its tools do not edit source files.